**Q: Honest question from a cautious person: why doesn't Claude Duet just ask my permission for every single thing? Wouldn't that be the safest setup?**

Anthropic's concern is approval fatigue, which it calls a serious issue. When people receive too many requests, they learn to tap through them, sometimes without adequate consideration. An agent that acts while you're away therefore has to know when to stop and ask, and has to do so at the right cadence. Anthropic says it spent a lot of time calibrating how often Claude Duet, its proactive agent, asks for approval. It also says it will continue to adjust that calibration over time.